The Amplitude plugin in the Claude marketplace covers six areas of work, according to its listing on claude.com. It instruments Amplitude analytics, discovers product opportunities, analyzes charts, creates dashboards, manages experiments, and helps users understand users and accounts. These six tasks are what the listing means when it says the plugin lets people use Amplitude as an expert analyst.